Months ago, someone on a smart-home support bot put a global variable in charge of whether declined questions go to a backup Claude model. Each server caches the value at boot. Now some servers resend and others don't, and no log line complains.

Resending a declined request to another model is fallback, and the declined response is a classifier refusal (`stop_reason` is `refusal`). A shared flag or cached setting can drift and leave a request uncovered, with no error. The refusal itself comes back as HTTP 200, so it raises no alarm either.

The best practice on Claude Platform is to set fallback on the request, so that coverage doesn't depend on state held elsewhere. To catch remaining holes, the team logs each refusal and each fallback-served response and alerts on the gap between those counts.